**Worked example: one day of a Claude Code `policyHelper` on a Mac**

An administrator deploys a macOS plist whose `policyHelper` key names an executable that computes managed settings. In JSON form the value is:

```json
{
  "policyHelper": {
    "path": "/usr/local/bin/claude-policy",
    "timeoutMs": 5000,
    "refreshIntervalMs": 300000
  }
}
```

The plist is an eligible location. Claude Code reads the key from the managed source it would select under `"first-wins"` source selection, and it runs the helper only when that source is the macOS plist, the Windows HKLM registry or the managed settings file.

**09:00.** A developer starts Claude Code. Server-managed settings deliver the policy at launch, so they take precedence over the plist and the helper does not run.

**10:30.** A later settings fetch reports that the server-managed settings were removed. Claude Code runs the helper right then, without waiting for the next launch. The run succeeds, and its output governs the rest of the session. A failure here would have ended the session with the same message as a failed startup run.

**13:00.** The developer opens a new session. The helper runs at startup and then again every five minutes, because `refreshIntervalMs` is `300000`.

**14:05.** The service that the helper calls stops responding, and a background refresh passes the 5-second limit. Refreshes are held to the same `timeoutMs` and failure rules as the startup run, so this one fails. The session continues under the last successful policy, and `/status` lists the failing refresh with its reason.

**14:20.** A refresh succeeds. Its output replaces the previous managed settings without a restart, and `/status` stops showing the failure.